# Security review checklist: memory stores and vaults

Use these checks before launching a Claude Managed Agents session that attaches memory stores (text documents that persist across sessions) or vaults (registered third-party credentials). They reflect the feature inventory in Anthropic's launch-your-agent repository.

1. **Read the `access` value on each store.** A store is attached in `resources[]` as `{type:"memory_store", memory_store_id, access, instructions}`. Leaving `access` out gives `read_write`. The alternative is `read_only`.

2. **Ask whether the agent handles untrusted input.** Combined with `read_write`, such input allows prompt injection to poison memory for future sessions. Reference material should be attached `read_only`.

3. **Decide before the session starts.** Stores can be attached only at session creation, and the accompanying `instructions` text is capped at 4096 characters.

4. **Know how to retire a store.** Besides retrieve, update and list, a store can be deleted or archived. Archiving makes it read-only and cannot be undone.

5. **Review who holds workspace keys.** Vaults are workspace-scoped, so anyone with a workspace key can reference one by putting its `vlt_…` ID in `vault_ids` at session creation.

6. **Do not expect to read secrets back.** A vault is created with a `display_name` and optional `metadata`, credentials are registered in it once, and Anthropic handles OAuth refresh. All secret values are write-only and never returned.

7. **Plan revocation.** Access through a vault is revoked by deleting or archiving.